**Getting metadata and digests for a skill that is not listed**

A host application sometimes holds the URI of an Agent Skill (a `SKILL.md` plus any supporting files) that the MCP server's listing leaves out. The address might have come from the user, from another skill or from the server's instructions. The host can still obtain the skill's entry, with its metadata and digests. Under the Model Context Protocol's Skills Extension proposal SEP-2640 (2026-04-23, a Final historical record), this is classed as retrieval, separate from the two discovery mechanisms, and the method that performs it is `skills/get`.